For a week, the builder of a recipe-scaling chatbot has been rewording one system prompt line: "be quick", "don't overthink", "keep it light". Some versions shorten Claude's reasoning and others do nothing.

The effort setting is the better first control for adaptive thinking, the mode in which Claude decides per request whether and how long to think. Effort levels (`low`, `medium`, `high`, `xhigh`, `max`) are calibrated, whereas prompts are sensitive to the exact words used. He should choose a level first and add prompt guidance only if the amount of thinking is still off. When a phrasing has no effect, the fix is a more direct one, such as ending the user message with `Answer directly without deliberating.` On Claude Fable 5.2, Claude Sonnet 5.5 and Claude Haiku 5.5, prompts don't reliably reduce thinking, so lowering effort is the route there.